# How to use three November 2026 security controls on Claude Platform

Three beta capabilities released on November 5, 2026, cover network access, member sign-in, and security reporting. Each is managed in a different place.

## Restrict where requests can come from

Set up an IP allowlist for your organization in the Claude Console. Enter IPv4 addresses, IPv6 addresses, or CIDR ranges, with a maximum of 1,000 per organization. Requests to covered services are then refused when they arrive from an address that is not listed, which narrows the places where a leaked API key is usable. Check which services are covered before relying on the list, and include every address that your own servers use.

## End a member's sign-ins

For a Claude Enterprise (claude.ai) organization, call the Admin API to sign a member out of Claude everywhere. The capability is in beta and uses a beta header. It does not remove anyone: the person remains a member of the organization and is able to sign in again. There are also things that the request doesn't end, so review those limits before treating it as complete.

## Read Security posture results

Claude Enterprise organizations can retrieve Security posture data through the Compliance API, also in beta. This request returns the organization's current results:

```
GET /v1/compliance/organizations/{organization_id}/security_posture
```

For history, use the Compliance API's Activity Feed. It records changes to attestations made on the **Security posture** page, found in claude.ai under **Organization settings**. The endpoint shows the present state, and the feed shows the attestation changes.